A computer science student has reproduced a flaw in a scanning tool she uses for coursework and wants to write it up properly. She has never filed a vulnerability report and doesn't know what to put in it.

The tool is the Claude Security plugin for Claude Code, and its security policy lists what to include, as far as the reporter can:

- the plugin version, taken from `.claude-plugin/plugin.json`
- the platform and the Claude Code version
- reproduction steps
- the impact the reporter believes the issue has

The policy's wording is "Include what you can of," so she supplies each item she is able to. She sends the write-up privately through Anthropic's responsible disclosure program, described at https://www.anthropic.com/responsible-disclosure-policy, rather than posting it as a public GitHub issue.